# Decision guide: which string field answers which question (TypeScript Agent SDK)

Three fields in the TypeScript Agent SDK's message types take a fixed set of string values. Each answers a different question.

**"Why did auto mode deny a tool call with no verdict from its safety check?"** Look at `auto_mode_unchecked` on `SDKPermissionDenial`, the record of a denied tool use. The field is optional and needs Agent SDK v0.3.337 or later.

| Value | Meaning |
| - | - |
| `no_check_in_session` | The safety check is not run for the session. |
| `no_verdict` | The check produced no verdict on this one call. |

**"Which sort of window did the session go over?"** Look at `over_limit.kind` on `SDKContextUsage`, the structured `/context` report exported from v0.3.232. The `over_limit` object appears only when `total_tokens` is greater than `raw_max_tokens`, and it states the excess in `tokens_over`.

| Value | Meaning |
| - | - |
| `hard_limit` | Claude Code takes the window to be the model's own limit, past which the API refuses requests. |
| `compaction_window` | The window comes from compaction policy and might or might not equal the model's limit. |

Do not use this field to decide whether the API will accept the next request. It records only how Claude Code resolved the window.

**"What do the tokens in this breakdown row represent?"** Look at `kind` on `SDKContextUsageCategory`, one row of the report's `categories` array.

| Value | Meaning |
| - | - |
| `used` | The tokens are content that sits in the context window. |
| `free` | The tokens are the part of the window still remaining. |
| `buffer` | The tokens are reserved for compaction. |
| `deferred` | The tokens are tool schemas held outside the window, left out of the usage calculation and shown for awareness. |